A scheduled task in Claude Cowork makes contract intake repeatable. Ask Claude to set one up, or open Scheduled in the sidebar. This request runs a customized contract-to-ledger skill, which extracts ASC 606 fields from signed contracts:

```
Set up a scheduled task for every weekday at 5pm: run the contract-to-ledger skill on any executed contract added to Revenue/Intake since the last run, append to the intake sheet, and post the exception list to #revenue-ops.
```